# Questions and Answers: Zoom Webhooks in the Zoom Plugin for Claude

**Which skill covers Zoom webhooks, and where does it live?**
The skill is `setup-zoom-webhooks` (`/setup-zoom-webhooks`). It ships with the partner-built Zoom plugin in Anthropic's GitHub repository anthropics/knowledge-work-plugins. Webhooks in this context are Zoom events delivered over HTTP.

**When is it meant to be used?**
It is a reference skill, intended for the stage after routing to an event-driven workflow. The tasks that it names are implementing subscriptions, verifying signatures, handling delivery, dealing with retries and selecting event types.

**Which events report on a meeting?**
The skill's list of common events has three of this kind. `meeting.started` says that a meeting has started, `meeting.ended` says that it has ended, and `meeting.participant_joined` says that a participant joined.

**What help does it give when something breaks?**
Two files serve that purpose. `RUNBOOK.md` offers 5-minute preflight checks to complete before deep debugging. `troubleshooting/common-issues.md` deals with signature verification, retries and URL validation.

**Is there official sample code from Zoom?**
The skill points to four GitHub repositories that it lists as official:

| Repository | Type |
|---|---|
| `zoom/webhook-sample` | Node.js |
| `zoom/webhook-to-postgres` | PostgreSQL |
| `zoom/Go-Webhooks` | Go/Fiber |
| `zoom/zoom-webhook-verification-headers` | Header auth |

Community repositories and multi-language samples by tanchunsiong appear in separate tables of the skill.